"Enterprise Readiness: A CISO's Guide to Deploying Claude" is an Anthropic webinar, available on demand, whose scope extends beyond chat use of Claude. Two of its topics concern that wider use. One is how to secure agentic work on a user's machine, and the other is how an organization can move from chat to Claude Code without losing visibility.